Under 200 words is the enforced limit for a business-facing contract summary, and four parts have to fit within it. There is a plain-English paragraph on the verdict and the nature of the agreement, a paragraph on the catch (whatever would come as a surprise later unless flagged now), a 2-3 item checklist of the stakeholder's actions, and a single closing line on approval timing. The format is required by stakeholder-summary, a skill in the commercial-legal plugin of Anthropic's claude-for-legal GitHub repository.